# Questions from a team adopting the Anthropic Terraform provider

**How do we keep everyone on one provider release?**
Commit `.terraform.lock.hcl`. The `terraform init` command chooses the newest release and records it there, and every machine then uses that release. It changes when someone runs `terraform init -upgrade`.

**Must we hand-write blocks for objects that already exist?**
Terraform can generate them. Look up the import ID on the resource's Terraform Registry reference page, and write an `import` block:

```hcl
import {
  to = anthropic_workspace.research
  id = "wrkspc_01AbCdEf23GhIj"
}
```

Running `terraform plan -generate-config-out=generated.tf` produces the resource block. Add whatever is missing, review with `terraform plan`, and complete the import with `terraform apply`.

**Will secrets and skill files come across?**
Neither can be imported, so you add both to `generated.tf`. Secrets belong in write-only arguments, recognizable by the `_wo` suffix, on vault credentials and on a deployment's GitHub repository. A skill's files belong in its `file` blocks.

**We want an encryption key on a workspace. Does the key's location decide the steps?**
No. The steps follow the platform that the provider block uses, wherever the key lives. On every platform, Anthropic must be granted access to the key before you attach it.

**Our provider block uses Claude Models on Google Cloud (Anthropic managed). What are the steps there?**
Terraform handles the first part: apply the `anthropic_external_key` resource. The remainder happens in the Claude Console, where you verify the key and attach it to the workspace.